Mei, a platform engineer at a university on Claude Enterprise, is writing a test for the script that sets up faculty groups. She wants to assert what the response says about where a new group came from, and she doesn't know which value to expect.

Her script calls Create RBAC Group in the Claude API, the beta endpoint `POST /v1/organizations/rbac_groups` (RBAC is role-based access control). Groups created via the API have the source type `"direct"`. The response body carries this value in the `source_type` field:

```json
"source_type": "direct"
```

Mei's test can therefore create a group, read `source_type` from the returned object and compare it with the string `"direct"`. She doesn't send that value herself, since the request body takes only `name`. The endpoint is open to Claude Enterprise organizations only.